A property-management portal written in PHP already keeps its tenant-request format as a nested array, loaded from a config file. The team wants Claude's reply to follow that format without writing a class for it.

Structured outputs on the Claude API make the response follow a JSON schema sent with the request, and a schema from a file can go in as plain data. In the Claude PHP SDK, the associative array goes to `JSONOutputFormat::with()`, which sits inside `OutputConfig::with()`. The result is the `outputConfig` named argument of `$client->messages->create()`:

```php
$message = $client->messages->create(
    maxTokens: 1024,
    messages: [['role' => 'user', 'content' => $request]],
    model: 'claude-opus-5-6',
    outputConfig: OutputConfig::with(format: JSONOutputFormat::with(schema: [
        'type' => 'object',
        'properties' => ['unit' => ['type' => 'string']],
        'required' => ['unit'],
        'additionalProperties' => false,
    ])),
);
```

Every object in the array needs `additionalProperties` set to `false`, and unsupported schema features must be removed because they return a 400 error.